Answers from a running coach have to fit a smartwatch screen, so the developer set a very low output limit on every Claude request. Months of training chat now need condensing, and that limit leaves little room for a recap of paces, routes and race goals.

With threshold compaction on the Claude Messages API (beta, header `compact-2026-01-12`), the API summarizes older context during an ordinary request. The request's `max_tokens` value caps that summary as well as the reply. Any request carrying the `compact_20260112` edit should therefore allow plenty of output, such as 16000. In Python with Claude Opus 5.6:

```python
response = client.beta.messages.create(
    betas=["compact-2026-01-12"],
    model="claude-opus-5-6",
    max_tokens=16000,
    messages=messages,
    context_management={"edits": [{"type": "compact_20260112"}]},
)
```

Anthropic's sample chats ask for short answers in the message wording ("Briefly, ...") while leaving `max_tokens` at 16000.